# Design note: Claude Code hooks that behave consistently across Windows machines

Whether Claude Code finds Git Bash changes two things about a shell-form command hook, which is a hook whose command runs through a shell.

## The shell changes

Without Git Bash, a shell-form hook that has no `shell` value runs in PowerShell, where a hook written for Bash can fail. For Bash hooks, install Git for Windows. If Git Bash is already installed in a place Claude Code doesn't find, set `CLAUDE_CODE_GIT_BASH_PATH`. Either change is followed by starting a new session.

## The failure behavior changes

On most events, Claude Code carries out the action when a hook fails. Windows without Git Bash differs for shell-form hooks on `PreToolUse`, `PermissionRequest`, and `PreSkillShellCommand`: with `onFailure` unset, a failure or timeout can block. Any exit code besides 0 or 2 counts as failure, even alongside JSON that doesn't deny the call. The error contains `blocking because Git Bash wasn't found, so only exit code 0 or 2 counts as this hook's verdict.` Versions before v2.1.309 said `blocking because Git Bash wasn't found and this hook doesn't set "shell" to "powershell", so only exit code 0 or 2 counts as its verdict.`

## Consequence for PowerShell guards

A PowerShell guard hook with `onFailure` unset relies on Git Bash being absent. Installing Git for Windows to fix a Bash hook makes that guard stop blocking on failure once Claude Code finds Git Bash. Set both properties explicitly:

```json
{
  "type": "command",
  "shell": "powershell",
  "command": "& \"$env:CLAUDE_PROJECT_DIR\\.claude\\hooks\\guard.ps1\"",
  "onFailure": "block"
}
```

`"onFailure": "block"` (v2.1.295 or later) blocks the call on a failure or timeout with or without Git Bash. `"shell": "powershell"` keeps the hook in PowerShell rather than Git Bash.